**Code review: routing Claude's authorization request**

A developer is adding Claude as a sign-in option (in beta) to a remote MCP connector with a Verified listing. The draft below is pseudocode for the connector's authorization server.

```
on authorization request from Claude:
    read the person's identity from the request
    create the account
    return our authorization code to Claude
```

**Comment 1: Claude's request doesn't establish identity.** It asks for access to the person's account. Sign-in with Claude uses OpenID Connect (OIDC), where Anthropic is the OpenID provider and this server is the client. The OIDC sign-in runs inside the OAuth flow that connects Claude to the server, so a second request is needed, sent by the server to `auth.claude.com`.

**Comment 2: the identity step is missing.** That second request is an authorization code flow with PKCE. After the person approves it, the server exchanges the returned code for a signed ID token.

**Comment 3: the draft ignores what the person chose.** Claude adds `idp_hint=claude` when the person selected **Continue with Claude** in its **How do you want to sign in?** dialog box. When Claude shows no dialog box, people connect through the normal login page, so that branch must remain.

The revised pseudocode:

```
on authorization request from Claude:
    if the request has idp_hint=claude:
        send sign-in request to auth.claude.com (PKCE)
        exchange the returned code for the ID token
        find or create the account
    else:
        show the usual login page
    show the permission screen
    if the person allows access:
        return our authorization code to Claude
```